**I'm writing an allowlist. Which model IDs accept context editing on the Claude API?**

Twenty models support context editing, a beta feature enabled with the header `context-management-2025-06-27`. Grouped by class, they are:

- **Fable:** `claude-fable-5-2`, `claude-fable-5-1`, `claude-fable-5`
- **Mythos:** `claude-mythos-5-2`, `claude-mythos-5-1`, `claude-mythos-5`, `claude-mythos-preview`
- **Opus:** `claude-opus-5-6`, `claude-opus-5-5`, `claude-opus-5`, `claude-opus-4-8`, `claude-opus-4-7`, `claude-opus-4-6`, `claude-opus-4-5-20251101`
- **Sonnet:** `claude-sonnet-5-6`, `claude-sonnet-5-5`, `claude-sonnet-5`, `claude-sonnet-4-6`
- **Haiku:** `claude-haiku-5-5`, `claude-haiku-4-5-20251001`

Copy the last Opus entry and the last Haiku entry carefully, because those two IDs carry date suffixes. Support doesn't imply identical thinking defaults: Claude Haiku 4.5 keeps thinking only for the turn in progress, while Claude Haiku 5.5 keeps all prior thinking.